**Why is `hipaa` among the Claude thread error values?**

*Writing an error handler for message threads and mapping each `unsupported` value to a fallback. This one surprised me.*

It appears because message threads, the beta Messages API feature used through `/v1/messages` with the `thread` parameter, are not eligible for HIPAA. They are not eligible for zero data retention (ZDR) either. Threads don't support organizations that have HIPAA readiness enabled. The API rejects most unsupported thread requests with a 400 error and the code `thread_unsupported_request`, and when `error.details.unsupported` holds `hipaa`, it means the organization has HIPAA readiness enabled. Since this is an organization setting, the handler's fallback is to send the full conversation without `thread`. Use the same fallback for any value you don't recognize, because the API can add values.